A month's Zoom Video SDK usage is found in two stages: list every session between the month's first and last day, then fetch each session's participants and total their participant-minutes (the summed time of all attendees). The Zoom plugin's billing guide in anthropics/knowledge-work-plugins gets the last day from `new Date(year, month, 0).getDate()` and does the listing with the function below, which `calculateMonthlyUsage` calls.

```javascript
async function getSessionsInRange(from, to) {
  const response = await axios.get(
    'https://api.zoom.us/v2/videosdk/sessions',
    {
      params: { from, to, page_size: 300 },
      headers: { 'Authorization': `Bearer ${accessToken}` }
    }
  );
  
  return response.data.sessions;
}
```